A school club's treasurer wants to see what his Gmail tagging script is doing while it runs, and he wants to shut it down cleanly before leaving for the day.

The Accounting Email Listener, the Python script in the email-agent demo of anthropics/claude-agent-sdk-demos, prints real-time feedback in the console. The output shows how many accounting-related emails it found, each email it labeled with subject and sender, and when the next check runs:

```
[2024-10-29 14:30:00] Checking for accounting emails...
  Found 3 new accounting-related email(s)
  ✓ Labeled: Invoice #12345 - October 2024... from accounting@company.com
  ✓ Labeled: Payment Receipt - Transaction... from payments@service.com
  ✓ Labeled: Monthly Budget Report... from finance@organization.com
  Successfully labeled 3 email(s) as 'finance'

Next check in 5 minutes...
```

To stop the listener gracefully, he presses `Ctrl+C`. It shows the total number of emails processed before exiting.